**`Command killed: its output file was replaced or could no longer be verified`**

This result tells you that Claude Code stopped a Bash command while it was still running. Claude Code saves each Bash command's output to a file under its temp directory and checks that the path still leads to the file it created, with no symbolic link, extra hard link, or moved directory redirecting it. The message appears when that check fails partway through the command. It is the same check that produces the `task output swap refused` message.